Something looks wrong to an engineer at a parking payments company. She set the pricing rules repository so that Claude could only read it, confirmed the change, and then saw Claude write to it from the operations channel in Slack.

The setting worked, but it covers one Claude Tag Bundle. A Bundle gives Claude GitHub access wherever it is attached in Slack, through a write access list and a read-only list. A read-only entry isn't a block on other Bundles. In any channel where another Bundle grants write access to the repository, Claude can still write to it.

She should read the other Bundles' lists through the Claude Tag API (beta, Claude Enterprise organizations only) and look in each `repositories` field for the repository or an `owner/*` entry that covers it. Writes remain possible wherever such a grant applies.